**Q: How do I make an agent stop and check with a person before certain steps? I'm using Claude Code, if that matters.**

A: What you want are escalation triggers. Anthropic's "Zero Trust for AI Agents" guide uses the term for rules that identify what requires human review before an agent proceeds. Its examples of things that might require approval are high-value transactions, access to sensitive data categories and communications with external parties. The guide says to define thresholds that balance security against operational efficiency.

Claude Code supports this natively in two ways: through the `"ask"` parameter in `settings.json`, and through hooks.